Fewer false positives is the benefit Anthropic claimed for pairing a more capable grading pipeline with manual review of attacks that succeeded. The change was forced by the loss of the grader model from November 2025, which could no longer be used. Anthropic applied the new grading when it reran its initial browser prompt injection evaluation for the August 2026 general availability of Claude in Chrome.